The EFS terms must be accepted by a platform whose customers apply directly to Anthropic for Enterprise Frontier Safeguards (EFS) on Claude Platform. Acceptance happens when the platform sets up its organization, and it is required even if the platform accepted the zero data retention (ZDR) terms earlier. For these customers, a separate flow stands in for the first three standard onboarding steps: checking eligibility, creating and marking the user profile, and waiting for Anthropic's approval.